`claude remote-control` is a Claude Code CLI command that lets you spawn a new local session from the mobile app. It is available on Pro, Max, Ultra, Team, and Enterprise plans and requires CLI v2.1.51 or later. It differs from the `/remote-control` slash command, which controls a local session from your phone or the web. Remote control is off by default and may be disabled by your organization's policy.

```
claude remote-control
```